**Q: I've been burned by analytics tools that hand me a bare number and no hint of where it came from. When Claude answers using Lifesight, will I know what the figure means and whether anything is missing?**

Lifesight says you will. Its listing in the Claude marketplace states that results from the Lifesight connector include units and provenance, meaning the origin of a figure. The listing also says that unavailable data and limitations are clearly identified. This is Lifesight's own claim about its connector, which links Claude to your workspace in its marketing measurement platform. The flagging of gaps is relevant because the insights on offer depend on the models, experiments and data sources that your workspace has.